**Q: I just started using Claude for M365 at work. Is my chat history sitting on a server somewhere, or on my laptop?**

It's on your laptop. Claude for M365 saves four kinds of data on each user's own device: chat history, uploaded skills, connector registrations, and sign-in credentials. Office runs the add-in inside a webview, which is an embedded browser, and the add-in writes to that webview's browser storage.

Local storage does not mean that nothing is ever transmitted. Some of this data still leaves the device while you are using the add-in. The stored copy that you see later in the add-in, though, is the one on your own machine.